**Self-check: Claude models and first requests, with answers**

**1. A job must be fast and cost-effective. Another needs both speed and intelligence. Which Claude API model IDs fit?**
The first job fits Claude Haiku 5.5, `claude-haiku-5-5`. The second fits Claude Sonnet 5.6, `claude-sonnet-5-6`.

**2. Which model is the starting point when a task has no special demand, and what sits above it?**
Claude Opus 5.6 (`claude-opus-5-6`) is the recommended default for most work, including complex agentic coding. Above it is Claude Fable 5.2 (`claude-fable-5-2`), for the hardest long-running agentic and research tasks, at 2x the Opus 5.6 pricing. These two require 30-day data retention, with zero data retention open to some organizations.

**3. Write a basic Messages API request to Claude Haiku 5.5 in Python.**
It sets `model`, `max_tokens` and `messages`:

```python
import anthropic

message = anthropic.Anthropic().messages.create(
    model="claude-haiku-5-5",
    max_tokens=1024,
    messages=[{"role": "user", "content": "Name three rivers."}],
)
print(message)
```

**4. Must a message's `content` be a string?**
No. In a request it can be a string or an array of blocks.

**5. Send the same request from a shell with the `ant` CLI.**

```bash
ant messages create \
  --model claude-haiku-5-5 \
  --max-tokens 1024 \
  --message '{"role": "user", "content": "Name three rivers."}'
```

**6. How does the `ant` CLI take several messages?**
There are two ways. Repeat the `--message` flag, or supply `model`, `max_tokens` and `messages` as YAML on standard input, for example with a heredoc that begins `ant messages create <<'YAML'`.